**I've built the custom tool result object in Java, but I can't find a "submit result" method on my Claude Managed Agents session. Where does it go?**

It travels as an event through the general send call. Add the result to `EventSendParams.builder().addEvent(...)`, build the params, and pass them with the session id to `client.beta().sessions().events().send`:

```java
import com.anthropic.models.beta.sessions.events.BetaManagedAgentsUserCustomToolResultEventParams;
import com.anthropic.models.beta.sessions.events.EventSendParams;

client.beta().sessions().events().send(session.id(), EventSendParams.builder()
    .addEvent(BetaManagedAgentsUserCustomToolResultEventParams.builder()
        .customToolUseId("sevt_abc123")
        .addTextContent("All 42 tests passed.")
        .build())
    .build());
```

Replace `"sevt_abc123"` with the id of the `agent.custom_tool_use` event you are answering. This send is the last step. First check that event's `evaluated_permission`, and if it is `ask`, confirm the call before running the tool. For `deny`, run nothing and send nothing.